A volunteer running a neighborhood book club uses Claude on the Free plan. He has drafted the year's reading schedule in Claude Docs and tries to send it to each member's email address from the doc, without success.

Free plans can't send invitations. What he can do is share by link: on Free, Pro, Max, and Ultra plans, a Claude Docs doc can be shared with anyone who has the link. He opens the doc, clicks "Share," turns on "Anyone with the link," and passes the link to the members himself. People who use the link can only view the doc.

Inviting people by email is available on Pro, Max, and Ultra plans. On one of those plans he could invite members by address, and they would sign in to Claude to open the doc.